**Passage deduplication: three formatting rules for Claude search results**

Passage deduplication fixes a search tool result that prints one list per sub-query and therefore repeats passages. In a Claude API application it follows three rules: each passage appears once, it carries tags for all the queries that returned it, and it retains the label the model cites it by. The change covers new results only, leaving those from earlier turns as they are. When repeats make up a small share of input tokens, the fix is skipped.